**Q: My bot server is running and ngrok gave me an HTTPS address. Where do I tell Zoom about it?**

You register it in Zoom Marketplace. The chatbot setup example in the team-chat skill of the Zoom plugin, a partner-built plugin in Anthropic's knowledge-work-plugins repository, gives five steps for a Zoom Team Chat bot:

1. Open your app in Zoom Marketplace.
2. Go to **Features** → **Team Chat Subscription**.
3. Set **Bot Endpoint URL** to your server's public HTTPS address followed by `/webhook`. With the example's ngrok address, that is `https://abc123.ngrok.io/webhook`.
4. Set **Slash Command**, the text that users type in chat to reach the bot. The example uses `/mybot`.
5. Click **Save**.

The `/webhook` suffix matches the route that the example's Express server defines:

```javascript
app.post('/webhook', handleWebhook);
```